**I assume there's one form for everything, so a copyright complaint about a Claude output goes in the same place as a report of illegal content?**

No, copyright is handled separately. Anthropic's reporting form is for content that you believe violates Anthropic's usage policies or local laws and should be removed or restricted. It covers all content types, both in Claude outputs and in shared Claude content. Copyright and trademark disputes follow their own instructions from Anthropic. A report about content that breaks a usage policy or a local law therefore belongs on the form, while your copyright complaint goes through the copyright and trademark process.